After a few test requests to a new workspace, a cloud admin opens the bucket, finds new objects, and reports that Safety Cases and Transcripts are flowing. The report goes further than the evidence. With Enterprise Frontier Safeguards (EFS), a beta feature, on Claude Models on Google Cloud (Anthropic managed), those objects don't show that either Transcripts or Safety Cases reach the bucket. What the admin is looking at belongs to a different category of EFS data, called Sealed Safety Data.